A manual SCIM sync in Claude Enterprise can be triggered while background changes from the identity provider are still processing. In that case the organization takes the most recent change for each member or group. If multiple changes are queued for the same member or group, the admin may need to resync again to make sure that everything applies correctly.